**`organization_type` handling rules**

`organization_type`, returned by List organizations in the Claude Compliance API, should be handled case by case:

- `claude_enterprise`: a claude.ai organization on the Enterprise plan.
- `claude_team`: a claude.ai organization on the Team plan.
- `claude_platform`: a Claude Console organization.
- `null`: any other kind, such as a claude.ai organization on another plan.

Anthropic can add values, so an unrecognized string belongs in the same branch as `null`.